**Looping over claimed sessions with the Python SDK**

To start a sandbox for every session claimed from a self-hosted Claude Managed Agents (beta) queue, a Python host process reads the environment key from `ANTHROPIC_ENVIRONMENT_KEY` and uses it twice: once as the client's `auth_token` and once as the poller's `environment_key`. This fragment belongs inside an async function, and `launch_container` stands for your own launcher:

```python
async with AsyncAnthropic(auth_token=environment_key) as client:
    async for work in client.beta.environments.work.poller(
        environment_id=environment_id,
        environment_key=environment_key,
        auto_stop=False,
    ):
        await launch_container(work)
```

The type of each `work` value is `BetaSelfHostedWork`, imported from `anthropic.types.beta.environments`.